Were the claims fact-checked against primary sources? Were statistics cross-referenced? Did a colleague look over the output? An author who worked with an AI tool like Claude answers such questions specifically, and also explains how they steered the collaboration, what feedback they gave and how they supplied the right context. These answers form the "what you reviewed and your general involvement" element of an AI diligence statement, the written account of AI's part in the work.